Before letting a new tool touch his firm's files, an office manager named Devraj wants to know whether it can only look at them or can also change and remove them.

For the AI Lawyer plugin, the Claude marketplace listing answers this directly. It says the plugin can "Read, create, update and permanently delete authorized documents, conversations and cases; draft, revise and export agreements."

Two words in that sentence matter for Devraj. "Authorized" limits the four actions to the documents, conversations and cases that have been authorized. "Permanently" qualifies the deletion, so the plugin is more than a reader and what it deletes is gone for good. Agreements get their own three verbs in the listing: AI Lawyer can draft them, revise them and export them.